To let both the Claude SDK and the `ant` CLI find an API key without passing it to them explicitly, store the key in an environment variable that they check automatically. For Claude Managed Agents (beta) on the Claude API, the order is to create the key and then export it. Exporting lasts for the shell session you are in, so shells opened later are not covered by it. The variable is named `ANTHROPIC_API_KEY`:

```bash
export ANTHROPIC_API_KEY="sk-ant-..."
```